**Registering an EFS customer and vouching for them in the same request**

A single request both identifies an end customer to Anthropic and declares that the customer is on Anthropic's eligibility list. Companies offering Enterprise Frontier Safeguards (EFS) through Amazon Bedrock send the customer's name, the ID of the list they checked, and the beta `platform-efs-attestation-2026-11-05`. What returns is a `uprof_` ID to keep, and nothing further should be done until Anthropic has approved that profile. The Python method is `client.beta.user_profiles.create`:

```python
import anthropic

client = anthropic.Anthropic()
list_id = "elst_011CZkZEw1jJdr7oATSiWoB2"

profile = client.beta.user_profiles.create(
    name="Example Co",
    policy_attestations={
        "efs_edc_20261119": {"type": "list", "eligibility_list_id": list_id},
    },
    betas=["platform-efs-attestation-2026-11-05"],
)
```